# Decision Guide: What /legal-clinic:build-guide Does at Each Early Fork

The build-guide skill belongs to the legal-clinic plugin in Anthropic's claude-for-legal repository. It helps a law school clinic's supervising attorney write a guide that configures the student-facing skills for a practice area. Several checks come before the interview on intake questions.

**Are you the supervising attorney?** The skill looks at the Role under `## Who's using this` in `~/.claude/plugins/config/claude-for-legal/legal-clinic/CLAUDE.md`.
- If the role is "Supervising attorney," it continues.
- If you are a supervisor with a different role recorded, it stops and points you to `/legal-clinic:cold-start-interview` to set it.
- If you are a student, it stops and suggests `/legal-clinic:ramp` or asking your supervisor to author a guide.

**Which clinic is the guide for?** The options are Immigration, Housing, Family, Transactional, Criminal defense, Consumer and Other. Choosing Other prompts for a short name that becomes the filename in lowercase with hyphens, for example `transactional-nonprofit.md`.

**Does the profile list that area?** The skill checks the practice areas under `## Clinic profile` in CLAUDE.md. An unlisted area still gets its guide, but the student-facing skills will not route intakes to it until the profile lists it. You can add it later with `/legal-clinic:cold-start-interview --redo`.

**Does a guide already exist for it?** In that case you choose among three paths: revise it section by section, start fresh and overwrite it, or see what is there first.

**Do you run more than one practice area?** Multiple guides are fine, one per area, and the skill aims for 5–10 minutes each. Re-run the command to revise one.